**Why a monorepo with small plugins can be rejected by Claude Tag**

A team might keep a few small plugins inside a large monorepo and find that it is refused as a plugin marketplace for Claude Tag. Plugin size isn't what gets measured. The default behavior, both at registration and at each sync afterward, is to fetch the entire GitHub repository as a single archive, so the rest of the monorepo counts too. That download is capped, and the cap is the 512 MiB archive limit.